**Q: I work in market research and often compare how companies are staffing up or shrinking. My understanding is that the Aura plugin for Claude covers hiring and attrition as well as plain headcount. Have I got that right?**

Yes, according to Aura's listing on the Claude marketplace, where the plugin is billed as company intelligence and workforce analytics. The listing names five things that Aura enables users to do. They can search company databases, analyze employee headcount trends, track hiring and attrition rates, explore corporate structures, and benchmark workforce metrics across industries. Hiring and attrition rates therefore appear as their own capability, separate from headcount trends. For comparison work like yours, the cross-industry benchmarking of workforce metrics is the other relevant item on that list.